**Surely a legacy model is discounted? We're staying on Claude Sonnet 5 to save money over Claude Sonnet 5.6.**

There is no such saving in the base price. Claude Sonnet 5 and Claude Sonnet 5.6 both cost $2 per million input tokens (MTok) and $10 per million output tokens.

Real differences in base price appear when you look at the other current models:

| Model | Input / MTok | Output / MTok |
| :---- | :---- | :---- |
| Claude Haiku 5.5 | From $0.10 | From $0.50 |
| Claude Sonnet 5.6 | $2 | $10 |
| Claude Opus 5.6 | $4 | $20 |
| Claude Fable 5.2 | $8 | $40 |

Relative to Claude Sonnet 5, Opus 5.6 charges double and Fable 5.2 four times as much. The Haiku 5.5 numbers are starting prices.